**Q: I assumed that once my Mac app passes Apple's attestation, it can send Claude requests to any host I configure. Is that right?**

No. App Attest authentication works only when the app sends its requests to the Claude API at `api.anthropic.com`. If your requests go to a different host, this authentication method isn't available for them.

App Attest is designed for iOS and macOS apps that call the Claude API straight from the device: the installation proves it is a genuine build, Anthropic issues it a short-lived access token, and no proxy sits in between for you to run. To use it through the Claude for Foundation Models Swift package (beta, requiring the OS 27 betas), keep your traffic pointed at `api.anthropic.com`.